**How to set up the Zoom plugin for Claude and find its guidance on masking customer fields**

The Zoom plugin is a partner-built Claude plugin for planning, building, and debugging Zoom integrations. It sits at `partner-built/zoom-plugin` in Anthropic's `knowledge-work-plugins` repository on GitHub.

1. Install the plugin's directory as a local Claude plugin. The plugin manifest is `.claude-plugin/plugin.json`, and the bundled Zoom MCP connectors are defined in `.mcp.json`.

2. Before using the bundled MCP servers, export bearer tokens for the Zoom surfaces that you want Claude to use:

```bash
export ZOOM_MCP_ACCESS_TOKEN="your_zoom_user_oauth_access_token"
export ZOOM_DOCS_MCP_ACCESS_TOKEN="your_zoom_docs_mcp_access_token"
export ZOOM_WHITEBOARD_MCP_ACCESS_TOKEN="your_zoom_user_oauth_access_token"
```

3. Pick a slash workflow, which is an explicit command implemented as a skill under `skills/`. The `/start` workflow takes a Zoom app idea and routes it to the right product and build path, while `/setup-zoom-oauth` helps choose the auth model, scopes, and redirect flow for a Zoom app.

4. When sensitive customer fields have to stay hidden from agents, open `skills/cobrowse-sdk/examples/privacy-masking.md`, the privacy masking example of the plugin's `cobrowse-sdk` skill. Its advice is to configure masking selectors, the settings that identify what to mask, for those sensitive fields. The purpose it states is to keep agents from viewing the protected values.

5. Follow the two references that the privacy masking example lists, "Features (official)" and "Get Started". The example states the goal in one sentence and does not show how a masking selector is written.